**I've shipped plenty of front-end code, and my understanding is that joining a Zoom Video SDK session isn't enough: the app also has to subscribe to events. Correct?**

Correct. The video-sdk/web skill in the partner-built Zoom plugin (anthropics/knowledge-work-plugins) flags this as critical: "The SDK is event-driven, you must listen for events". In the Zoom Video SDK for Web, you register handlers with `client.on`. Receiving another participant's screen share, for example, depends on the `active-share-change` event:

```javascript
client.on('active-share-change', async (payload) => {
  if (payload.state === 'Active') {
    await stream.startShareView(canvas, payload.userId);
  } else {
    await stream.stopShareView();
  }
});
```

Chat messages arrive through `chat-on-message`, and recording status through `recording-change`. The skill has an Event Handling example for the required events and an Events Reference for all event types.